**An added directory's plugin stays off after you answered the prompt**

You launch Claude Code with an extra directory, answer the prompt that appears, and the plugin that directory turns on is still missing. In v2.1.319 or later, the likely cause is unsaved trust. Claude Code ignores the marketplace declarations (`extraKnownMarketplaces`) of an untrusted added directory. In an interactive terminal session it also ignores each `true` under that directory's `enabledPlugins` setting. The prompt you answered belongs to `--add-dir` and doesn't save trust for the directory, so the trust check on `--add-dir` directories keeps skipping those entries.